**I'm new to this. Once Claude has a Sprite, which tools in the plugin deal with actually running things on it?**

Execution is handled by three tools on the Sprites MCP server: `exec`, `exec_kill` and `exec_list`. The first has no suffix and is simply named `exec`. The other two, by their names, kill an execution and list executions. They fit the purpose that the Sprites listing in the Claude marketplace gives a Sprite, namely a hardware-isolated execution environment for arbitrary code in the form of a persistent Linux computer. The plugin's tool list also has a separate group of six tools whose names begin with `service_`.